**In what order do the messages go once my Python code has the tool's output and thinking is turned on?**

Send three messages: the original user message, the assistant's content unchanged, and a new user message holding the tool results. Build one `tool_result` dictionary for each `tool_use` block, with that block's `id` as `tool_use_id`. Here `client` is an `anthropic.Anthropic()` instance, `weather_tool` is the tool definition from the first request, and `response` is that request's reply:

```python
tool_results = [
    {
        "type": "tool_result",
        "tool_use_id": block.id,
        "content": "Current temperature: 72°F",
    }
    for block in response.content
    if block.type == "tool_use"
]

continuation = client.messages.create(
    model="claude-opus-5-6",
    max_tokens=16000,
    thinking={"type": "adaptive", "display": "summarized"},
    tools=[weather_tool],
    messages=[
        {"role": "user", "content": "What's the weather in Paris?"},
        {"role": "assistant", "content": response.content},
        {"role": "user", "content": tool_results},
    ],
)
```

The unchanged assistant content carries any `thinking` blocks, which the Claude API requires back during tool use.